Putting Claude in a Slack workspace does not mean paying a new fee for each person who tags it. On Team and Enterprise plans, Claude Tag charges for what gets done in channels, threads, and group DMs rather than for seats. The cost comes out of a pool that an Owner in the Claude organization funds in the organization's billing currency, and that pool is called the usage balance. A one-to-one DM is handled differently when its sender has connected a Claude account: it bills to that person's seat.